**Q: I'm in Manual mode in the Claude tab, a shell command didn't run, and I never got a prompt to approve it. Isn't Manual mode supposed to ask me?**

It doesn't ask when the provider's review flags the command. In Claude Desktop on 3P 19.39161.1 or later, including deployments on Amazon Bedrock, a Claude tab session in **Manual** mode asks the inference provider to review Claude's shell commands. If the review flags one, the command doesn't run and Claude doesn't ask the user. No Claude Desktop setting turns this review off.

The main conversation skips the review on earlier models: Claude 3 models (including 3.5 and 3.7), Claude Opus 4 and 4.1, and Claude Sonnet 4 and 4.5. There, the `builtinToolPolicy` configuration key decides on every command.